Two subagent questions come up in the Claude Agent SDK for TypeScript: which agent is used when no type is named, and how to see the subagents that are available. Leaving the type out selects the `general-purpose` agent, because version 0.2.70 changed `AgentToolInput.subagent_type` to optional with that default. To view the available subagents, a developer calls a Query interface method from version 0.2.63, `supportedAgents()`.